Nothing from a compromised machine carries over to its replacement when a self-hosted Agent Proxy in Claude Code has been exposed: the old files and backups are both off limits. Settings and the request hook come instead from copies stored somewhere other than that machine. The key and the certificate authorities (CAs) are new, as is the cloud identity where one is required, and the host is a fresh VM or pod. New runners, stripped of the old CAs, are the final thing to start. This is the "set up a new proxy" step.